**Q: Offering EFS via Amazon Bedrock and also Google Cloud. How do I keep customer traffic apart from internal use there?**

Use each platform's own container. When you offer Enterprise Frontier Safeguards (EFS) to your own customers (end customers), the general rule is to serve them from an external organization kept separate from your internal one. Two cases replace that organization with something else:

- **Claude Models on Google Cloud (Google managed):** serve end customers from a separate project.
- **Amazon Bedrock:** serve end customers from a separate account.

Promptable and non-promptable offerings can share that project or account, so you don't need one for each kind. If either offering is non-promptable, ask your account team which requirements apply on the cloud platform before you create any user profiles.